# Briefing: the `zoom-oauth` skill in the Zoom plugin

The Zoom plugin, a Claude plugin for planning, building and debugging Zoom integrations, keeps its authentication reference in a skill named `zoom-oauth`. The file is `partner-built/zoom-plugin/skills/oauth/SKILL.md` in the GitHub repository anthropics/knowledge-work-plugins.

**Purpose.** The skill is intended for use once a task has been routed to an auth workflow. It supports decisions about app credentials, grant types, scopes and token refresh behavior, and it also covers debugging Zoom OAuth failures.

**Role.** Its frontmatter sets `user-invocable: false`, and it describes itself as background reference for Zoom auth and token lifecycle behavior. The stated order is to prefer `setup-zoom-oauth` first and then consult `zoom-oauth` for the exact flow, scope and error details.

**Triggers.** An excerpt of the frontmatter shows the phrases associated with the skill:

```yaml
name: zoom-oauth
user-invocable: false
triggers:
  - zoom oauth
  - zoom authentication
  - server to server oauth
  - s2s oauth
  - zoom access token
  - zoom refresh token
  - authorization code flow
  - device authorization
  - pkce
  - oauth error 4709
  - oauth error 4733
  - oauth error 4735
  - redirect uri mismatch
```

**Supporting files.** Five links serve as quick navigation:

- `RUNBOOK.md` is a 5-minute runbook of preflight checks to run before deep debugging.
- `concepts/oauth-flows.md` explains which flow to use and how each one works.
- `concepts/token-lifecycle.md` deals with expiration, refresh and revocation.
- `examples/s2s-oauth-redis.md` is linked as production examples: Redis caching, MySQL storage and auto-refresh.
- `troubleshooting/common-errors.md` covers error codes 4700-4741.